**Tutorial: reading your first custom tool definition line by line**

The shortest route into custom tools in Claude Managed Agents (beta, header `managed-agents-2026-04-01`) is a single Python SDK call:

```python
agent = client.beta.agents.create(
    name="Weather Agent",
    model="claude-opus-5-6",
    tools=[
        {
            "type": "custom",
            "name": "get_weather",
            "description": "Get current weather for a location",
            "input_schema": {
                "type": "object",
                "properties": {
                    "location": {"type": "string", "description": "City name"},
                },
                "required": ["location"],
            },
        },
    ],
)
```

**`tools`.** The list holds one entry. No `agent_toolset_20260401` entry appears, so the agent has no built-in tools and `get_weather` is all it can call.

**`"type": "custom"`.** This marks an operation that your own application performs. The division of labor matches user-defined client tools in the Messages API: you declare what is available and what comes back, while Claude decides on the timing and the arguments.

**`name`.** `get_weather` is acceptable because it avoids the three reserved patterns. A new custom tool cannot begin with `mcp__`, cannot begin with `ant__`, and cannot reuse a built-in tool's name: `bash`, `read`, `write`, `edit`, `glob`, `grep`, `web_fetch` or `web_search`. Breaking the rule produces a 400 error.

**`description`.** One short phrase is enough for a demonstration, but this is the field to expand before real use, since a very detailed description is by far the most important factor in tool performance. Aim for three to four sentences, and go longer when the tool is complex. Say what the tool does, when to use it and when not to, what each parameter means and how it changes the behavior, and which caveats or limitations matter.

**`input_schema`.** The schema declares one string property, `location`, and lists it as required.